Ask an AI such as Claude to "Pick a random number between 1 and 10" and 7 often comes back, whereas a random number generator gives each number about 10% of the time. People favor 7: Kubovy and Psotka (1976) asked 558 people for the first digit that came to mind, and about 28% chose it. An AI learns from human writing and answers by statistical probability, so it returns that likeliest choice. This explanation comes from Claude Academy's beta course AI Fluency for Scientists, which presents its chart of AI answers as an illustration and not a measurement.